**I made a Claude Code routine a while back and forgot how I set it up. Where can I see everything about it in one place?**

Open its detail page. Routines are now called cloud scheduled tasks (in research preview), and they're listed at claude.ai/code/routines. Click the task in the list and the detail page opens.

That page shows the task's repositories, its connectors, the saved prompt, its schedule, its API tokens, its GitHub triggers, and a list of past runs. So you can confirm both what the task is configured to do and what can start it, then click any past run to open it as a full session and see what Claude did.